**Q: I'd like a `SessionStart` hook to refuse to start Claude Code when I'm on the wrong branch. How do I block from there?**

You can't block from that event. `SessionStart`, `SubagentStart`, and `PostModelSwitch` are context-only hook events in Claude Code, with no blocking or decision control. What they can do is pass a string into Claude's context window through `hookSpecificOutput.additionalContext`, so your hook can state the branch:

```json
{
  "hookSpecificOutput": {
    "hookEventName": "SessionStart",
    "additionalContext": "The current branch is main"
  }
}
```

`SessionStart` accepts four more fields: `initialUserMessage`, `watchPaths`, `sessionTitle`, and `reloadSkills`.